A person's plugin in Claude Code can normally reword a built-in tool in the session's tool pool, and that rewording stands, as does the user tier's handling of any other tool that is not the organization's. The outcome changes once an organization's plugin in the `prepend` tier, the tier above a person's plugins, also hooks `tool.list`. Its additions are then indistinguishable from the tools the engine built, so each listed name retains the organization's entry instead. This behaviour comes from the sec-default mod, Claude Code's built-in security default for organizations.